The hillclimb state schema, version 2, defines `state.json` for eval reports on Claude Platform. That file sits between two programs. An adapter reads the run directory in whatever layout it happens to have and produces the state. A renderer takes the state and produces `report.html`. `state.json` is the single handoff from the first program to the second, so the adapter deals with the directory layout and the renderer works from the schema's fields.